"I hit an authentication error and couldn't finish this turn" is a message that Claude posts in Claude Tag when its own request fails an authentication check. The message does not point to the credential of a connected service. If a credential for something like Datadog or Linear is failing, that problem shows up differently, as a tool error inside Claude's reply. Claude Tag's troubleshooting page has an entry under the message's wording.